**I'm on a Windows laptop and saw "Installation was killed before it could finish" while installing Claude Code. Is that a PowerShell installer message?**

It isn't. The native Windows install scripts never print that text. It comes from the install script that macOS and Linux use:

```bash
curl -fsSL https://claude.ai/install.sh | bash
```

That same script handles installs inside WSL, so on a Windows machine the message points to an install run in WSL, not one run from PowerShell or CMD. The script prints it when its `claude install` step is terminated by a signal, and it includes the exit code, which tells you which fix applies.